`default_config` on an `mcp_toolset` entry sets `defer_loading` once for an entire MCP server in the Claude API. It applies when tools reach Claude through the MCP connector and should load only after the tool search tool discovers them. The same entry's `configs` sets `defer_loading` tool by tool, for cases where a server's tools need different treatment. For these MCP tools the setting isn't written on individual tool definitions, which is how it's done for tools that a developer defines directly.